Does new user text give Claude a fresh token budget when it travels with tool output? It does not. The message below mixes a new instruction with a tool result, and it still belongs to the running agentic turn, since the client is answering a tool call made in that turn:

```json
{
  "role": "user",
  "content": [
    { "type": "tool_result", "tool_use_id": "toolu_01", "content": "<npm audit output>" },
    { "type": "text", "text": "Also check the Dockerfile." }
  ]
}
```

The presence of `tool_result` blocks decides the matter in task budgets, the Claude API beta enabled by `task-budgets-2026-03-13`.